Anthropic's Pricing page failed to load while an engineer at a wind-farm operator was costing a maintenance-log analyzer, so she computed Claude API rates herself from the Usage and Cost Analytics API: cents from `GET /v1/organizations/analytics/cost` over tokens from `GET /v1/organizations/analytics/usage`. Two situations limit what such numbers are worth, and she checks both.

The first is the plan. On a seat-based Claude Enterprise plan, `/cost` and `/usage` alike reflect usage credits only. If rates can't be derived from that data, she asks the account's owner for the current ones.

The second is the model. Her tool sends one-page logs and also whole years of them. If its model has long context pricing, meaning prices that change with prompt length, a derived rate has to be checked against the Pricing page before she uses it.